An oversized chat won't stop the rest of your Claude history from reaching your Team or Enterprise workspace: it is simply left out, and the last screen tells you the number of chats affected. Your other conversations arrive with their in-chat artifacts, attachments, and uploaded files. The instructions you wrote for Claude come too, as do the settings for which repositories and Drive folders each project syncs, called project sync configurations. All of this is part of what a personal-to-organization migration moves.